**We get `403 linked_billing_required`. I figured we could absorb the cost with `bill_to: "self"`, as with other billing refusals, but it doesn't help. Why not?**

This error in Claude Platform linked billing (beta) means that Anthropic has limited your organization to billing customers. Your organization can't pay for Claude API requests itself, so `bill_to: "self"` isn't a working fallback for you.

Start by checking whether the request bills a customer at all. It must either use a customer's access token or set `bill_to: "user_profile"` in `billing_policy`. With `billing_policy`, send the beta header `user-profiles-billing-2026-10-01`. Unless you use a customer's access token, `bill_to: "user_profile"` also needs the customer's user profile ID in the `anthropic-user-profile-id` header.